Server-side Anthropic credentials can see all Claude Managed Agents sessions in a workspace, other agents' sessions among them. When a web app lets the browser name which session to load, that client-supplied value ends up as a path parameter in an API call made with those broad credentials. A session ID arriving from the browser therefore cannot be accepted on faith, and that is the position taken by the assistant-ui × Claude Managed Agents quickstart in anthropics/claude-quickstarts.